The `cold-start-interview` skill in Anthropic's `legal-clinic` plugin (GitHub repository anthropics/claude-for-legal) is a law school clinic's one-time setup interview. It instructs Claude to sanity-check specific legal facts that the user states in an answer, where Claude is able to check them, before writing them into the configuration. This covers a rule citation, statute number, case name, deadline, threshold, jurisdiction or registration number. When the statement conflicts with Claude's understanding, or with something the user pasted, Claude is to raise the conflict, ask which version belongs in the profile, and tag it `[premise flagged — verify]`.